**We hire in batches and I'd love to send Claude organization invites about six weeks before each start date, just to get it off my plate. Is there a setting so they stay valid that long?**

There isn't one. Organization invites expire after 21 days, and the expiration period isn't configurable. An invite sent six weeks ahead would expire about three weeks before the new hire's first day. Send each invite within 21 days of when you expect the person to accept it. Because the Admin API manages invites, you can script the timing. In a Claude Console organization, inviting a member is a sensitive action that by default accepts only an access token with the `org:admin` scope. Delete pending invites you no longer need.